`tool_result` blocks sent in separate user messages reduce parallel tool use in the Messages API. A `tool_result` returns one tool call's output to Claude. If each arrives in its own message, the conversation reads as if Claude had asked for one tool at a time, which is a common reason Claude makes fewer parallel tool calls. One user message with all the results keeps Claude calling tools in parallel. This guidance accompanies a September 2026 demo on Claude Sonnet 5 (`claude-sonnet-5`), and results may differ on newer models.